Message queuing lets a Claude Managed Agents session take several messages back to back. Open the event stream, send the messages, then read that same stream; the agent answers all of them as a coherent turn. In this TypeScript sketch, `openStream` and `sendMessage` stand for helper functions that open the session's SSE (Server-Sent Events) stream and send a user message.

```ts
const stream = await openStream(sessionId);
await sendMessage(sessionId, "Summarize the README");
await sendMessage(sessionId, "Actually also check the CONTRIBUTING guide");
await sendMessage(sessionId, "And compare the two");
// read stream for the agent's response
```